**`-2 * KEEP_TURNS` explained**

`-2 * KEEP_TURNS` converts turns into messages in Anthropic's Python example of keep-tail compaction, the Claude API beta (header `compact-2026-09-04`) that summarizes older turns and keeps recent ones. The example defines a turn as one `user` message and the assistant's reply to it, which makes two list entries.

```python
KEEP_TURNS = 2
split = -2 * KEEP_TURNS
older, recent = history[:split], history[split:]
```

Here `split` is -4, so `recent` holds the last four messages and its first entry is a `user` message.